**Top-level fields of a Get Session response**

The example 200 response of Get Session (`GET /v1/sessions/{session_id}`, Claude API, beta) is a Managed Agents session object with `type: "session"`. Its other top-level fields are `id` (such as `sesn_011CZkZAtmR3yMPDzynEDxu7`), `agent`, `archived_at`, `async_tools`, `budget`, `created_at`, `environment_id` (such as `env_011CZkZ9X2dpNyB7HsEFoRfW`), `metadata`, `outcome_evaluations`, `resources`, `stats`, `status` (such as `"idle"`), `title`, `updated_at`, `usage`, `vault_ids` (such as `vlt_011CZkZDLs7fYzm1hXNPeRjv`) and `deployment_id`.